Claude.ai consumer offerings, such as Free, Pro and Max, have four cases in which Anthropic may use chats or coding sessions to improve its models. The user chooses to allow their chats and coding sessions to improve Claude. The conversation is flagged for safety review. The user explicitly provides materials to Anthropic, for example through the thumbs up/down feedback button. Or the user otherwise explicitly opts in to training, for example by joining the Trusted Tester Program. Any one of the four is sufficient.